# Four mistaken beliefs about Claude Messages API stop reasons

Each Messages API response that succeeds carries `stop_reason`, a field giving the cause for the end of generation. The statements below sound plausible and are wrong.

**"`end_turn` proves that all work is finished."** That fails for async tools. After an application answers a tool call with `status: "running"`, Claude may end its turn before the call completes. The application still owes that result and delivers it when it becomes available.

**"`stop_reason` names the stop sequence that matched."** It only says `stop_sequence`, meaning that Claude emitted one of the strings in the request's `stop_sequences`. A request with `stop_sequences=["END", "STOP"]` has two candidates, and the separate `stop_sequence` field of the response tells them apart. In Python:

```python
if response.stop_reason == "stop_sequence":
    print(response.stop_sequence)
```

**"A refusal arrives as an API error."** A refusal is reported as a stop reason. When Claude declines to respond, the response has `stop_reason: "refusal"`. The application reads `stop_details` and then retries on a fallback model. One exception applies: a request that enables Resumable Messages, the beta feature in which a turn can span several requests, handles `refusal` through that feature's procedure.

**"Tool calls in a response are always safe to execute."** A response marked `schema_enforcement_failed` is the counterexample. The value is rare and indicates that the output does not match the schema the application provided. The whole response is discarded, and its tool calls are left unexecuted. Code that runs every `tool_use` content block it finds, without first reading `stop_reason`, would miss this case.